**What a Claude apps gateway sign-in token proves**

A Claude apps gateway sign-in token identifies the developer who approved the sign-in. It says nothing about which program is using it. Claude Code has no client ID or secret of its own when it signs in, which leaves a gateway with no way to verify the program on the other end. `User-Agent` and other request fields can be set by any client, so operators should use them for routing or metrics and never as proof that a request comes from Claude Code.